**`region` and `project_id` for the `vertex` provider**

`region` and `project_id` tell a self-hosted Claude Managed Agents server where to reach Claude Models on Google Cloud (Google managed). The required `region` is either `global` or a location of Google Cloud's Agent Platform that offers your models. `project_id` identifies the project in which calls are made and to which they are billed. `model_id_overrides` can map a Claude API model ID to another ID.

```yaml
inference:
  provider: vertex
  region: us-east5
  project_id: my-project
  model_id_overrides:
    claude-haiku-4-5: claude-haiku-4-5@20251001
```